With potentially 100+ Agent Skills available, Claude needs a way to decide which one fits a request. An author supports that decision by separating two kinds of content. How the work is carried out goes in the remainder of `SKILL.md`, while enough detail about when to choose the Skill goes in one frontmatter field. That field is `description`, and since a Skill has only one, the information Claude needs for selection must fit there.